**Finding `fallback_message` in streamed and non-streamed thread responses**

`fallback_message` is the entry in `usage.iterations` that marks a response as written by a fallback model under server-side fallback. When you stream, take it from the final `message_delta` event. On a Claude API message thread (beta, `message-threads-2026-08-12`), look for it only after ruling out two stop reasons, `"refusal"` and `"schema_enforcement_failed"`, since each has its own recovery through a new thread. If `stop_reason` is neither and no such entry exists, send the next continue request as usual.